Where can a new system instruction go inside a Claude Messages API history? Check both neighbors. The preceding turn has to be a `user` message, including one that returns `tool_result` blocks, or an `assistant` message whose end is a server tool result. The next item has to be an `assistant` turn, unless nothing follows at all. This is the placement rule for mid-conversation system messages (`role: "system"` in `messages`) that carry content, whether `text`, `tool_addition`, or `tool_removal` blocks.